Masking credentials in request headers, letting outside programs connect into the container, and lifting filesystem restrictions for a whole session are unavailable with `windows.backend: 'mxc'` in the Anthropic Sandbox Runtime (srt). The matching settings are `network.tlsTerminate`, `network.allowLocalBinding: true` (per session or per command) and session-level `filesystem.disabled`, and MXC has no way to give them their usual meaning. For the last one, MXC is allow-list in both directions, so the closest request would tighten access instead; used per command, it retains the session's policy as srt-win does. The experimental MXC backend rejects all three with `backend_unsupported`.